# Briefing: student worksheets in the social studies differentiation skill

**What they are.** For a social studies lesson, the `k12-lesson-differentiation` skill in Anthropic's k12-teacher-skills repository produces three student worksheets: `worksheet_group_a`, `worksheet_group_b` and `worksheet_group_c`, for the Below, At and Above tiers. None of them may carry teacher notes, look-fors or rationale.

**What every worksheet includes.** Each has a vocabulary glossary, sentence stems, an "If you finish early" anchor task and an open-ended reflective prompt. The skill ties this to rubric item O5, UDL across all tiers. These elements come from `shared`, the common content that all tiers draw on, so they are identical across tiers by construction.

**Vocabulary and stems.** The glossary is pulled with `from_shared: vocabulary`. The renderer formats the term–meaning pairs on its own, and for that reason the skill tells Claude never to type a pipe-character table into a `text` field. Under the line "You can use these sentence supports:" the template prints two stems:

- "This source shows ___ because ___. This matters because ___."
- "My strategy was ______ because ______."

**Tasks.** Tasks are brought in one at a time, where N is the task number, with this block followed by a workspace block:

```json
{"type": "from_shared", "key": "tN", "label": "N"}
```

Source-analysis task text is therefore the same on all three tiers and is never re-typed. Writing space after each task is automatic, so no answer boxes are added for tasks.

**Tier differences.** A task may have at most one scaffold block, placed directly above it and labeled "For Task N — ...". Such blocks appear only on the Below worksheet and follow the fade set by the skill's rules R4 and R7. Add-ons for a single tier, such as the Above "Go further" extension, get their own headed sections.